**Where does the Claude Approvals config go, and what's a minimal example?**

Put it in `.claude/approvals.yml` in your GitHub repository. The file is called a policy, and you write it as a list of rules. Here is a policy with a single rule that asks for two people on every change:

```yaml
# .claude/approvals.yml
version: 1
mode: observe
rules:
  - purpose: "A change takes two people, and Claude doesn't approve."
    paths: ["**"]
    verdict: { claude: comments, seats: 2 }
    advisory: [claude/code_review]
```

Because of `mode: observe`, the **Claude Approvals** check shows what this policy would decide without enforcing it. One of the two people can be the author. Claude Approvals reads the policy from the default branch, and the feature is in public beta for Claude organizations on Team and Enterprise plans.